**Claude Opus 5 specifications**

Claude Opus 5 (`claude-opus-5`) launched on July 24, 2026, as a step-change improvement over Claude Opus 4.8. Its context window is 1M tokens, which is both the default and the maximum, and it supports 128k max output tokens. Thinking is on by default. Pricing is $5 / $25 USD per MTok (million tokens), unchanged from Claude Opus 4.8.